Comparing a security control's value in code is best done against the organization's effective settings, since `current_value` in the Compliance API's Security posture results on Claude Platform is display text that can be reworded. The link between the two is `setting_name`, which matches an entry's `name` in the same organization's effective settings. Three cases need handling: the field is `null` for a control that reads no entry, the search may find no match, and two controls may point to the same name.